**Q: We barely log anything in HubSpot, no emails or calls really. Can't the lead-triage skill just sort whatever scores it gets and give me the list anyway? Some ranking seems better than none.**

The skill takes the opposite view. The HubSpot scoring reference for the lead-triage skill, in Anthropic's Small Business plugin, warns that a CRM with no logged engagement scores every lead the same. Its example is ten leads with ten identical composite scores of 0. Sorting identical scores produces an arbitrary order, and the reference says that presenting such an order as a priority list "is worse than saying nothing." For that reason, the skill has Claude check for flat scores before it shows any ranked list.